A data steward at a furniture retailer keeps her company's data in Informatica's IDMC platform and has started using Claude for everyday questions. She wonders whether there is a ready-made way to let Claude look into those datasets and find the company's mastered records, so that she does not have to build a connector herself.

The Claude marketplace on claude.com lists a plugin called Informatica Data Exploration. Its listing describes it as a "Domain-agent MCP for data exploration and MDM entity discovery in IDMC." MCP is the Model Context Protocol, through which a server offers tools to an AI agent, and MDM is master data management. The plugin covers both halves of her question: exploring data, and discovering MDM entities. To set it up, she opens the listing at claude.com/marketplace/plugins/informatica-data-exploration and uses the "Add to Claude" button, which opens in a new tab.